The Sources line in an /alts-brief brief, from Anthropic's Claude for Financial Advisors plugin, sits above the position table and names each platform read with the status its read returned: `OK`, `NOT CONNECTED`, `NOTHING FOUND` or `PARTIAL`. A liquid platform the advisor didn't name as book of record is listed as "not read — [system] is the book of record". The skill also tells Claude to cite the platform behind the alternative-investments data, whether iCapital, Addepar, CAIS or more than one, and to name which one each figure came from when the book spans several.